**Choosing the organization's default design system**

To make one brand the organization's default in Claude Desktop on third-party (3P), an admin puts it first in the list of design systems. With `acme-design-system@acme-brands` ahead of `acme-events@acme-brands`, the former becomes the default. That list lives in the **Design systems** row of the Enterprise Admin Console, or in `artifactsDesignSystemPlugins` for MDM and bootstrap servers. Every entry joins two names taken from `marketplace.json`, the plugin's and then the marketplace's, in the form `plugin@marketplace`.